**An upgrade test that only looks for failures**

A dental-supply wholesaler checks each upgrade of its ordering assistant by scanning logs for failed requests. After moving self-hosted Claude Managed Agents from 0.16.0 to 0.20.0, that scan would come back clean while three behaviors had changed, since releases after 0.16.0 raised no error for any of them:

- A number sent as a memory store's `access` grants the opposite permission. Send `read_only` or `read_write`.
- An event stream closes after 10 minutes without an event, although the turn might still be running. Reconnect and list past events.
- Existing fast mode agents run at standard speed if they miss the fast mode requirements. This affects Claude Opus 4.8, and any model on Amazon Bedrock, Microsoft Foundry, or a `bedrock-invoke` model gateway.

The team should inspect client code and agent configurations for these three cases directly.